**Workato's internal adoption of Claude**

Workato connected Claude to its own internal business systems through MCP, and employee adoption of Claude then increased by more than 700%. Anthropic's case study headlines this result as a 7x increase in employee adoption after deploying MCP servers, the connections that let Claude reach business data. Usage spiked after Workato activated MCP servers for Gong, Salesforce and internal data systems.